**Local changes in a read-only memory store: how long they last**

A locally changed file in a read-only memory store (`access: "read_only"`) persists in a Claude Managed Agents self-hosted sandbox until one of two events occurs. If that memory gets a new version in the store, the worker's next sync overwrites the file with the new version. If the worker finishes with the session, it removes the store's directory. The worker is the process on your host that downloads and syncs stores. This beta feature offers the same outcome whether `bash`, a custom tool or an MCP server made the change.